**Who is eSentire, and what does it use Claude for?**

eSentire is a medium-sized cybersecurity company based in North America. It works as a managed detection and response (MDR) provider, a service that watches customers' systems for attacks and acts on them, and it protects millions of endpoints across thousands of customers worldwide. Its product, the Atlas platform, uses Claude to run autonomous threat investigations. Those investigations analyze signals from four kinds of telemetry (endpoint, identity, network, and cloud) with the aim of catching and containing attacks in minutes. Anthropic's customer case study lists the product eSentire uses as the Claude Platform and names AWS as the partner.